Getting metrics out of a database does not have to mean writing the SQL yourself. Claude Code can fetch and analyze the numbers on request, as long as the database offers a CLI, an MCP, or an API. For BigQuery, tell Claude to use the `bq` command-line tool and keep a BigQuery skill in your repository. The Claude Code team's take on this workflow: "Personally, I haven't written a line of SQL in 6+ months."